The Analytics API and OpenTelemetry can relate a Claude Enterprise group's spend on unified Claude (chat plus Claude Cowork) to its mix of chat and sessions. Usage and cost data (beta) from the API gives the group's total on the "Chat and Cowork unified" line, by member and day. Activity data splits those same members and days into chat and sessions. OpenTelemetry then supplies an estimated cost for each request in a cloud session, where agentic work runs. Turning on the API and creating its key is reserved for the Primary Owner.